**Q: A colleague says Claude for Government's idle sign-out is 12 hours by default now, but our tenant shows 24, and our event log has a change to it by Anthropic. Who's right?**

Both observations fit. Release 2026.11.24.1 changed the default **Session idle timeout** from 24 hours to 12 hours. An existing tenant that was on the default wasn't shortened: it keeps 24 hours as a saved value, and the Compliance API shows that saved value as a change by Anthropic, which explains the entry in your log. The 24 hours remain until an administrator changes the setting or selects **Reset to default**. Be aware that resetting now gives 12 hours, not 24.